Where do the identifier, the summary and the working steps of an Agent Skill go? All three belong in one required file, `SKILL.md`. The identifier and summary are the two required YAML frontmatter fields, `name` and `description`, placed at the top between `---` markers. The steps for Claude go below in Markdown, under `## Instructions`, and concrete usage examples go under `## Examples`. A custom PDF Skill laid out on that template looks like this:

```markdown
---
name: pdf-processing
description: Extract text and tables from PDF files, fill forms, merge documents. Use when working with PDF files or when the user mentions PDFs, forms, or document extraction.
---

# PDF Processing

## Instructions
[Clear, step-by-step guidance for Claude to follow]

## Examples
[Concrete examples of using this Skill]
```